**`role: "system"` messages must stay in place**

A `role: "system"` message is a mid-conversation system message in a Claude API request. Left where it is and replayed verbatim, it does not trouble the preserved-thinking check. Moving it into the top-level `system` field invalidates every thinking block in the conversation. A library, proxy or gateway that forwards requests should therefore leave such a message exactly where the caller put it.